**Q: Nervous about leaving a Claude Managed Agents coordinator alone when it can launch workflow runs across dozens of sources. Can I put a $25 ceiling on it, and do the runs slip past that ceiling?**

Set a `budget` when you create the session; workflow runs count against it. In the Python SDK (beta), given an existing `agent` and environment `env`:

```python
session = client.beta.sessions.create(
    agent=agent.id, environment_id=env.id, async_tools={"type": "enabled"},
    budget={"type": "limit", "max_list_cost": {"amount": "2500", "currency": "USD"}},
)
```

Watch the unit. `amount` is a string of cents, which makes `"2500"` equal to $25.00 and `"500"` equal to $5. Writing `"25"` would cap the session at twenty-five cents. The budget goes on `client.beta.sessions.create`, whereas the `multiagent` block that enables subagents and workflows lives on the agent definition.